A museum is building an audio-guide assistant on the Claude API. Its developer wrote a script that converts eval runs into report input, and she needs to declare what each answer is graded on: historical accuracy and storytelling.

The hillclimb eval report reads a `state.json` file in the `hillclimb/v2` schema, and each grading criterion goes in its `metrics` array as a `Metric` object. The shape is `{ id, label?, kind, scale?, better? }`. The `id` is required, and it is the key under which that criterion's value appears in `scores{}`, so her script must write scores under exactly the same strings.

```json
"metrics": [
  { "id": "accurate", "kind": "binary" },
  { "id": "storytelling", "kind": "judge" }
]
```

She can leave out `label`, `scale` and `better` until she needs them.